Before opening a support request about a Claude call made through Microsoft Foundry, collect two values from that call's HTTP response headers. Support teams use them to find the request on the Anthropic side and on the Azure side. The headers are `request-id` and `apim-request-id`, the second being the Azure API Management identifier. Foundry includes these correlation request IDs in its responses for debugging and tracing, and a support request should quote both.